The statement `DROP DATABASE <database>_upgraded;` is the Kubernetes way to delete, permanently, the database of post-backup client writes that a self-hosted Claude Managed Agents restore leaves behind. A database administrator runs it while connected to the `postgres` database. Docker Compose deployments do the same thing with this command, run in the old Compose directory:

```bash
docker compose exec -T postgres sh -c 'psql -U "$POSTGRES_USER" -d postgres -c "DROP DATABASE ${POSTGRES_DB}_upgraded"'
```

Use either one only after you're sure those records aren't needed.